# Decision guide: which settings level holds a Claude Code control?

Claude Code takes settings from several levels: a project's settings, local settings, user settings, and managed settings that an administrator controls. Version 2.1.285 (September 29, 2026) changed which level counts in three cases.

| Goal | Level to use | What 2.1.285 changed |
|---|---|---|
| Keep an admin-required sandbox intact | The administrator's settings | Project settings lost the ability to loosen it |
| Stop Code Review and `/ultrareview` on a machine | MDM or the managed-settings file on that machine | `disableWorkflows` from elsewhere stopped blocking reviews |
| Set certain Windows system variables | User or managed settings | Project and local `env` stopped setting them |

**Sandbox.** Four moves were closed to project settings: widening or turning off a sandbox that an admin requires, replacing the proxy behind a managed deny list, extending a strict allowlist, and reopening managed read-denies. A repository that needs one more entry on a strict allowlist cannot add it through its own settings.

**Reviews.** Code Review's pull request reviews and the `/ultrareview` command were changed to run while `disableWorkflows` is on. The exception is a machine whose own administrator set `disableWorkflows`, through MDM (device management) or the managed-settings file. What matters is the machine that runs the review. An administrator who wants reviews blocked sets it there.

**Windows variables.** On Windows only, the `env` block of project and local settings stopped applying `ALLUSERSPROFILE`, `SystemDrive` and the `CommonProgramFiles` variables. Anyone who relied on a project file for these moves them to user or managed settings.